**Claude Security: setting up continuous monitoring**

Claude Security's continuous monitoring, introduced by Anthropic on October 21, 2026, is set up in three steps. A team first creates a project. It then connects its repositories, either through the Claude GitHub app, which includes support for GitHub Enterprise Server, or with an access token from GitLab and other Git providers. Finally, it chooses the branch and the scope for each repository.